Zero funding rounds for DeepMind, GitHub, Instagram, WhatsApp, YouTube or BeReal does not count as "no activity" in a deal flow digest. These companies, among others, are subsidiaries with no independent funding rounds, so the correct label for them is "acquired/subsidiary," given as context. The distinction is one of the entity resolution rules in funding-digest, a skill for summarizing recent funding rounds that ships in the partner-built S&P Global plugin within anthropics/financial-services.